After a GitHub repository is renamed, another repository may take its old name. Sending that old name in a Claude Tag Bundle update can then give Claude in Slack access to the wrong repository. Anyone who keeps a saved list for the beta Claude Tag API, which only Claude Enterprise organizations can use, should first correct its names from a fresh read of the Bundle's repositories.